The Resend connector in the Claude marketplace works with both automations and events on the Resend email platform. For automations, it can create, list, get, update and remove them, and it can review the runs of an automation. For events, it can send one to trigger automations for a contact, and it can create, update and remove event definitions. Its tools include `create-automation`, `get-automation` and `get-automation-runs`.